**Where's the PDF export in Claude Sheets?**

There isn't one yet. Claude Sheets, the spreadsheet built into Claude, is in beta, and PDF export is among the features it doesn't have so far. To download a sheet, export it as an .xlsx file or a CSV file. You can also use "Send to" when you want to continue working in another tool. If the goal is just to let someone see the sheet, open it and click "Share." With the "Anyone with the link" option, the sheet opens only for people signed in to Claude, and they can only view it.